# Review Comments on a Draft for the MCP Transports Working Group

The draft below was written for the Model Context Protocol (MCP) Transports Working Group (WG). The comments check each item for scope.

```text
Draft: new MCP transport binding
1. Define message framing and envelope metadata
2. Define cancellation, termination, and connection lifecycle
3. Define which tokens grant access to which operations
4. Rename a tool-registration helper in an SDK
5. Add a billing extension for our product
6. Have this WG take ownership of the conformance suite
```

**Items 1 and 2: keep.** Framing, delivery, request and envelope metadata, cancellation and termination, and connection lifecycle are transport binding topics. The scope reaches future transports as well as existing ones, and it also includes backward compatibility. Check the text against the current specification's transport overview, which defines where a binding ends and core protocol semantics begin.

**Item 3: remove.** Credential and token semantics, authorization policy, application identity, and authorization protocol mechanics are out of scope. Authorization mechanics stay with the Auth IG, and broader security requirements stay with the Security IG. This WG only coordinates on how a binding carries agreed authorization data.

**Item 4: remove.** SDK APIs and implementation details unrelated to transports fall outside the charter.

**Item 5: remove.** The charter excludes domain-specific extensions and implementation-specific product or business concerns.

**Item 6: rewrite.** The maintainers of the Conformance Testing project own the MCP conformance suite. The WG's part is to contribute transport scenarios and requirements, so the item should list the scenarios that this binding needs.